Claude Design, in its early form as Nate Parrott's small internal prototype at Anthropic, was picked up immediately by product designers for interactive prototypes. Parrott contrasts it with traditional design tools, where a click-through prototype means mocking up every state of every screen and wiring them together by hand. In Claude Design, he says, "you hand Claude your assets and say: make it work." Each artifact it delivers comes with a link that can be shared the way a doc is shared.